`hashicorp_vault`, as the value of `secret_store.type`, has a self-hosted Claude Managed Agents server hold vault credentials in HashiCorp Vault. It requires `secret_store.address`, the Vault server's `https://` URL, and exactly one of the login methods `token_file`, `kubernetes` and `approle`. Three further settings are optional. `secret_store.mount` is the path of the KV version 2 secrets engine and defaults to `secret`. `secret_store.namespace` is the Vault Enterprise namespace containing the mount and the login method. `secret_store.ca_cert_file` is the path of a PEM file with the certificate authority that signed Vault's certificate.